**`MAX_THINKING_TOKENS` in Claude Code**

`MAX_THINKING_TOKENS` gives Claude Code a fixed token budget for extended thinking on models that aren't using adaptive reasoning. Claude Code holds the budget within a range: at least 1,024 tokens, and at most one token below the request's max output tokens (`CLAUDE_CODE_MAX_OUTPUT_TOKENS` is the variable related to how that maximum is set). With the variable unset, the upper limit is used. The value `0` turns thinking off on the Anthropic API, but only for models that allow it.